**Troubleshooting: plugins stop working after a Claude Code allowlist goes live**

These cases apply to the managed setting `strictKnownMarketplaces`, the allowlist of sources from which Claude Code may fetch plugin marketplaces (catalogs of plugins).

**Symptom: `/plugin` shows `Marketplace "<name>" is not in the allowed marketplace list`, although the repository is listed.**

For `github` and `git` entries, the `repo` or `url`, the `ref`, and the `path` must each match or be missing on both sides. Compare the entry with the source that the developer added:

- *The source names a ref.* An entry without `ref` doesn't cover a source with `ref: "main"`.
- *The source type differs.* A `github` entry for `your-org/your-marketplace` doesn't admit a `git` URL that clones that same repository.
- *The URL is spelled differently.* A trailing slash, a `.git` suffix, or `ssh://` instead of `https://` makes it another value.

The fix is one entry for each source that developers add the marketplace from. For a `url` entry, check only the `url` value, because `headers` aren't compared.

**Symptom: plugins kept in a skills folder no longer load.**

Skills-directory plugins are folders that contain `.claude-plugin/plugin.json` under `~/.claude/skills/` or a project's `.claude/skills/`. Any allowlist that lacks the following entry stops them:

```json
{ "source": "skills-dir" }
```

The entry matches no marketplace, so adding it admits no new catalog. If the plugins remain unloaded afterward, check whether `strictPluginOnlyCustomization` is set. Locking any customization type with that setting keeps skills-directory plugins from loading with or without the entry. Plain skills, meaning a `SKILL.md` with no such manifest, are outside the allowlist's reach.